**Q: I'm happy to let Claude get on with most things, but I want to sign off on every email it sends through my connector. Can I lock down just that one action?**

Yes. A connector links Claude to an outside app and exposes individual tools, each with its own permission. Set the email-sending tool to "Always ask." Claude is built to ask you before each use of that tool, in chat and in Claude Cowork, whichever approval mode is active (Manual, Auto, or Skip).

There are limits. The setting isn't fully supported yet in Dispatch or research. It's rolling out gradually on Pro, Max, Ultra, Team, and Enterprise plans, so your account may not have it yet. On Team and Enterprise plans, your organization's settings take priority, which can keep the option from appearing.